To record, system by system, which EU AI Act role and risk tier apply, users of the Claude marketplace plugin AI Governance Legal have a dedicated inventory. Six roles are tracked: provider, deployer, importer, distributor, authorized representative and product manufacturer. Prohibited, high-risk and limited are among the risk tiers it records. The skill that keeps this inventory is called ai-inventory.